**The formula hierarchy in lbo-model**

The lbo-model skill in Anthropic's anthropics/financial-services GitHub repository (model-builder agent plugin) gives Claude a three-step hierarchy for each cell that needs a formula in a leveraged buyout (LBO) model. Step 1 is the template: an existing formula, which is verified and kept if correct, a comment or note, the row or column label, and patterns in neighboring cells. Step 2 is the user's instructions: a specified calculation method, stated assumptions, special requirements. Step 3 applies only if neither specifies: use standard LBO modeling conventions, document any assumptions made, and ask the user if genuinely uncertain.